Eight tools make up the tool list of one legal connector in the Claude marketplace. Three have names beginning with "get": `get_consultation_topics`, `get_valid_locations` and `get_attorney_availability`. Two end in "attorney_review": `request_attorney_review` and `attach_document_to_attorney_review`. The remaining three are `prepare_document_upload`, `check-attorney-consultation-entitlements` and `add-bap-to-cart`. Together they form the tool set of the LegalZoom connector for Claude, which offers attorney guidance and tools for business and personal needs.